When a student keeps a clear sense of what they are trying to learn and picks an AI system designed for education, they are practicing one of four competencies in the AI Fluency for Students course on Claude Academy. The course calls that awareness of the learning goal "problem awareness". Together with the choice of system, it makes up Delegation, the first of the 4Ds covered in the lesson "AI as a learning partner".